During football matches, a sports app posts a one-line caption after each play, and the captions arrive once the next play has begun. The same app writes a long tactical review overnight, where a delay bothers nobody. Both features currently call Claude Fable 5.2.

Claude Platform rates comparative latency relative to the current lineup. Claude Fable 5.2 and Claude Opus 5.6 are Moderate, Claude Sonnet 5.6 is Fast, and Claude Haiku 5.5 is Fastest. Moving the live captions to Claude Opus 5.6 would stay within the same rating, so Claude Haiku 5.5 or Claude Sonnet 5.6 is the better candidate, while the overnight review can remain on `claude-fable-5-2`. The ratings are not timings. Actual latency depends on prompt length, output length, and thinking effort, so those three are worth adjusting too.